# Detecting idleness and capturing logs in a headless Streamlit test

A script that drives a chat UI must decide when the application has finished working. The `drive.py` script in the `verify` skill of Anthropic's computer-use-demo (claude-quickstarts repository) shows one way to do it. The script uses Playwright to set the model, choose a tool version, optionally set the thinking mode and send a prompt. It then waits for the demo's sampling loop to go idle before dumping the chat transcript and every HTTP exchange.

Its signal is Streamlit's status widget, which is on the page while the Streamlit script, and so the sampling loop, is running:

```python
while time.time() < deadline:
    running = page.locator("[data-testid='stStatusWidget']").count() > 0
    msgs = page.locator("[data-testid='stChatMessage']").count()
    log(f"running={running} chat_messages={msgs}")
    if not running and msgs >= 2:
        time.sleep(4)
        if page.locator("[data-testid='stStatusWidget']").count() == 0:
            break
    time.sleep(5)
```

Three conditions end the wait early: the widget is absent, at least two chat messages exist, and the widget is still absent four seconds later. Otherwise the loop runs until the deadline.

Capture happens within the same run for a reason. Every Playwright run opens a fresh Streamlit session, so the "HTTP Exchange Logs" tab contains that run's requests and nothing else. The script opens the tab, expands each entry and saves the request headers, request JSON and response JSON, first masking the auth headers:

```python
txt = re.sub(r"(?im)^(`?)(authorization|x-api-key): .*$", r"\1\2: [REDACTED]", txt)
```

The saved files therefore show `[REDACTED]` in place of the `authorization` and `x-api-key` values.